**Fixing the remote video handler leak in ZoomVideoSDK.Wrapper**

A leaked `RemoteVideoHandler` is fixed by remembering each handler under its user's ID, according to the Windows Video SDK guide in the Zoom plugin of Anthropic's knowledge-work-plugins repository. When `SubscribeToUserVideo` creates a handler, it records it. Later, `UnsubscribeFromUserVideo` performs four steps: retrieve the handler, unsubscribe with it, delete it, and drop the record.

```cpp
RemoteVideoHandler* handler = m_remoteHandlers[userId];
videoPipe->unSubscribe(handler);  // Pass actual handler
delete handler;
m_remoteHandlers.Remove(userId);
```

Those steps run only when the user ID is present in the new tracking member, the `m_remoteHandlers` map.